**Q: I built a custom waiting room on the Zoom Video SDK for web. The advisor clicks Admit and the customer just stays where they are. Is this a known problem?**

Yes. The Video SDK web troubleshooting guide in the partner-built Zoom plugin (in the anthropics/knowledge-work-plugins repository) lists it among its pitfalls for custom waiting room flows, under the name command channel transfer message is "missed". The symptom is the one you describe: Admit is clicked, but the customer does not transfer to the main session. The guide says these pitfalls came up in production-style transfers from a waiting room to a main session. It traces this one to timing: a customer who was not yet fully in the waiting session misses the transfer message, because the command channel does not replay history.